**First refresh: 500. Immediate retry: no response at all. Third time lucky?**

No third attempt. Linked billing (part of the Claude Platform OAuth beta) allows one immediate retry after a refresh that might have worked at `auth.claude.com`. If that retry returns new tokens, store them and use only those. If it returns anything else, gets no answer, or can't go out in time, the refresh token must not be sent again.

Your answer is now lost with no way to recover it, so stop refreshing that customer and link them again. A read timeout, where the request got no answer in time, leads to the same outcome without any retry, because the refresh might still be running.